A migration guide on the Claude Platform covers the move to a newer Claude model, and it is worth working through because changing only the model ID can cause errors. The upgrade also calls for a fresh sweep of effort, the parameter that governs how much thinking, tool calling, and self-verification a model does. Both the default effort level and the amount of thinking at each level can differ from one Claude model to another.